**How many times may my code reject an answer and ask again?**

*My policy-handbook bot on Claude Managed Agents quotes passages, and I'd planned to loop until every quote checks out.*

A few times at most, so cap the loop. For a Q&A-style agent in Claude Managed Agents (beta), a check in application code that calls no model is acceptable, and confirming that each cited quote appears word for word in the document is a typical one:

```python
missing = [q for q in cited_quotes if q not in handbook_text]
```

When `missing` isn't empty, send the answer back to the same session, up to your small limit. Opening another session or calling a model to judge the answer is a second pass, which multiplies the cost of every answer and is discouraged.